# How to Run a Tool Loop Over MCP Sampling (SEP-1577 Design)

The Model Context Protocol (MCP) proposal SEP-1577, created 2025-09-30, added the `tools` and `toolChoice` params to `sampling/createMessage`, the request a server sends to get a model response through its client. They let the server run an agentic loop that spends the client's tokens, under user supervision. These steps follow the design as accepted; the current MCP specification governs present requirements.

1. **Confirm client support.** Tool use is fenced by the capability `sampling { tools {} }`:

   ```typescript
   interface ClientCapabilities {
     ...
     sampling?: {
       context?: object;
       tools?: object;
     };
   }
   ```

   If `clientCapabilities.sampling.tools` is absent, a request that defines tools or `toolChoice` MUST produce an error.

2. **Send the request.** Put the tool definitions, with their JSON schemas, in `tools`.

3. **Read the result.** In `CreateMessageResult`, `role` is `"assistant"`, and `stopReason` is `"endTurn" | "stopSequence" | "toolUse" | "maxToken" | string`. The open `string` exists for compatibility, so handle values outside the four named ones.

4. **Call the tools yourself.** The loop is server-side. When the response contains tool calls, the server has to execute them.

5. **Answer every call.** Each "assistant" message holding a `ToolUseContent` with an `id` MUST be balanced in `CreateMessageRequest.messages` by a "user" message holding a `ToolResultContent` that points to that id. The Claude API implementation requires this, because parallel tool calls there must all be responded to in one go.

6. **Sample again.** Call `sampling/createMessage` once more to inject the tool results, and return to step 3.